Rollup Breakdown (`ROLLUP_BREAKDOWN`) is a TRES Finance report that lists the individual transactions behind a rollup entry. Rollup rules are aggregation rules, and the report only matters when an organization uses them. The tres-report-advisor skill in the TRES Finance plugin for Claude Code says that if the organization does not aggregate transactions, Rollup Breakdown will be empty or identical to the Transaction Ledger.